The repository at github.com/anthropics/commerce-agents holds Claude for commerce, Anthropic's open-source blueprint, together with its setup instructions and safety documentation. It gives developers a starting point for two agents on Claude: a shopping agent that customers use inside an app, and a merchant agent for the people who run the store. The code is a reference implementation intended to be forked and adapted. It is not a supported product, and it is not a hosted service.